A technical program manager has a backlog item to move dozens of service interfaces over to a new setup. Her team's estimate runs to many months of effort, and she wonders whether anyone has cut such a job down with AI help.

One Salesforce product team did, according to Anthropic's Salesforce case study, originally published Oct 26 2026. The team used a Claude-based rule framework to migrate 33 API endpoints in 13 days. It had estimated the work at 231 person-days, and the case study described the API migration as 18x faster.

When she cites the example, the units deserve care. The 231 figure was the team's own estimate, in person-days, and the 13 figure was the number of days the migration took. The result belongs to a single product team and one migration of 33 endpoints.